**Showing "what the agent is doing" between tool calls**

*I'm new to this and building a status feed for a Claude Fable 5.2 agent. I want users to see lines like "checking the file now" but not the model's reasoning. Is there a setting?*

There is. Claude Fable 5.2 returns the narration it writes between tool calls as progress-update `thinking` blocks, at most one before each tool call, whereas Claude Opus 5 returns it as `text` blocks. Set `thinking.display` to `"updates"`, which is in beta, to receive those progress updates as text while the reasoning stays hidden. Setting it to `"summarized"` gives you both. With either value, have your interface render the non-empty `thinking` blocks that appear between `tool_use` blocks.